# Code review: request bodies for a threaded agent loop

This review covers a loop on the Claude Messages API that uses Message Threads (beta, header `message-threads-2026-08-12`), where the server stores the conversation and continue requests send only new messages. The submitted continue request, trimmed to the fields under review:

```json
{
  "thread": {"type": "continue"},
  "system": null,
  "messages": [{"role": "user", "content": "Next step."}]
}
```

**Comment 1: `thread` is incomplete.** A continue request needs `previous_message_id`, set to the latest response `id`. Without it the API returns a 400.

**Comment 2: remove `system`.** Sending `system` or `tools` on a continue request is a 400, even with a `null` value. Both this error and the one above arrive with no `error_code`, so the error handler must not assume that every thread 400 has one.

**Comment 3: fixed fields drift.** The author notes that the loop adds server-side `fallbacks` only on some turns. On the Claude API, `fallbacks` goes on every request of a thread or on none, and adding or dropping it returns a 400 `thread_fingerprint_mismatch`. The remedy for that code is to keep fixed fields the same, or to start a new thread.

**Comment 4: context editing.** The planned context editing will work only if it is `clear_thinking_20251015` with `keep: "all"`. Threads support no other kind.

**Comment 5: handle `thread_unsupported_request`.** On this 400, read `error.details.unsupported` if it is present. Remove the feature it names or resend without `thread`, and take the second path for any value the code doesn't recognize.